A nonprofit's part-time IT volunteer keeps a very small Claude Desktop policy on the staff Macs and wonders whether it will override what she now sets in the Enterprise Admin Console.

The answer depends on which keys are in that managed profile, the term for a macOS configuration profile, a Windows registry policy, or the Linux `/etc/claude-desktop/managed-settings.json` file. On a device whose profile sets only app-behavior keys, the console's settings apply. The exception is the keys that Claude Desktop takes from the profile alone.

She should therefore check that every key in her profile is an app-behavior key. A single other key changes the rules: the device then uses the profile's configuration until its user moves it to the console, and afterwards takes only a short list of settings from the profile, such as the network proxy keys and `disableWslSessions`.